**My agent skipped a step it was clearly told to do**

*So my Claude Managed Agents agent was supposed to edit a config file and then run the tests, but it wandered off and did something else. Is rewriting the prompt my only move?*

Review the tool results before you touch the prompt. Tool failures often explain unexpected agent behavior, so a failed call is a likely cause.

Open the session from the Sessions page of the Claude Console (`platform.claude.com/sessions`). The session viewer's Inspector, a resizable side panel, has a **Tools** tab that shows the failures of each tool, next to call counts and median duration. Select a tool to see its calls and jump to one in the transcript, where the inputs and results appear. The viewer is in beta and is accessible only to Developers and Admins.